Ingrid, a student building her first Windows desktop project around Zoom meetings, gets a failure code back at sign-in and wants a list of things to rule out one at a time.

When `onAuthenticationReturn()` fires with a non-success code, the Zoom plugin's Windows Meeting SDK checklist, in Anthropic's knowledge-work-plugins repository, gives five checks. The JWT token should be correctly formatted as three parts separated by dots. It should have been generated within the last hour. The app's SDK Key and Secret should match the ones used to generate it. The system clock should be accurate, because JWT validation is time-sensitive. Finally, no firewall should be blocking the Zoom domains `*.zoom.us` and `*.zoomgov.com`. Working down the list, Ingrid notices that her laptop's clock is wrong and corrects it.